Calls to a Claude Platform workspace's customer-managed encryption key in AWS KMS come from a different Anthropic account than the one that handles the storage bucket. If your resource control policy (RCP) statement denies AWS KMS actions and a workspace uses that kind of key, the account to add is `915198916910`. Assuming the IAM roles for the bucket, and working in Amazon S3 and AWS KMS as those roles, is done from `804820989669`, the account behind customer-owned storage in the Enterprise Frontier Safeguards beta.